# Worked example: sizing laptops for Claude Desktop on 3P tasks

An IT team plans to deploy Claude Desktop on third-party (3P) to Windows and Linux (beta) laptops. Claude Desktop runs a virtual machine on each device for tasks, where Claude works with the user's files and tools, and the team wants each user to have 30 GB for task working files.

**Step 1: start from the baseline.** The recommended free disk space is 20 GB or more on Windows and macOS, and 25 GB or more on Linux, measured on the drive that holds the application-data directory. Below about 16 GB free, the app can refuse to download the virtual machine.

**Step 2: add the larger disk.** In Claude Desktop 19.9903.0 and later, `workspaceVmDiskSizeGB` sets the size of each user's disk for task working files, from 10 GB (the default) up to 100 GB. Going from 10 to 30 is an increase of 20 GB, which is added to the baseline:

- Windows: 20 + 20 = 40 GB free
- Linux: 25 + 20 = 45 GB free

The key goes by its earlier name, `coworkVmDiskSizeGB`, before Claude Desktop 19.28495.0 and on a Claude apps gateway.

**Step 3: check memory.** Some laptops have 8 GB, the minimum, and others have the recommended 16 GB. Since the running virtual machine uses up to 4 GB, the 8 GB laptops can start it, but their tasks can be slow.

**Step 4: check the Windows page file.** Memory and page file combined should have at least 4 GB free when the virtual machine starts. The standalone readiness check warns when less is available, and the team can respond by closing other apps or enlarging the page file.